Every time Marcus asks Claude for help with his three-person bike repair shop, he pastes in the same paragraph about his trade, his staff and his priorities. He has installed the Claude Small Business plugin (Pro, Max, Ultra, Team or Enterprise plan), but its skills, the instruction sets for each task, ship with defaults written for a typical small business.

Customizing the plugin stores that context once. Marcus starts a new conversation and types:

```
Customize the "small-business" plugin for me based on my company.
```

Claude asks what the business does, who works there and what's hardest right now, then rewrites the defaults to match. The result appears as a file card, and Marcus selects **Save plugin** to add it to his account. From then on the skills carry his industry, team size, priorities and the way he likes things done.